`model`, `system`, `name`, and `description` are replaced with the new value when they appear in an agent update in Claude Managed Agents (beta). Two of them can also be cleared: pass `null` for `system` or `description`, written `None` in Python. The other two can't be cleared, because every agent needs a `model` and a `name`.

```python
client.beta.agents.update(
    agent.id,
    description=None,
)
```